When setting up a résumé-formatting tool, a developer copied a sandbox configuration that opens the public package registries. Her agent installs nothing ahead of time. It reads files uploaded by applicants and calls one template service.

She should drop that extra access. In Claude Managed Agents (beta), a cloud environment with `limited` networking grants access per host, and allowed hosts can generally receive uploads. A prompt injection, which is instructions planted in untrusted input such as those uploaded files, could use any such host to copy files out.

If the environment does not specify `packages`, keep `allow_package_managers` at `false` and put only the required hosts in `allowed_hosts`. With the Python SDK:

```python
environment = client.beta.environments.create(
    name="resume-formatter",
    config={
        "type": "cloud",
        "networking": {
            "type": "limited",
            "allowed_hosts": ["templates.example.com"],
            "allow_package_managers": False,
        },
    },
)
```

This advice applies only without `packages`. An environment that specifies them needs the flag set to `true`, or the API returns a 400 error.